The `.pkg` and `.dmg` files are the two installation formats offered for Claude Desktop for macOS. A `.pkg` is the standard macOS installer package, and it is the one recommended for enterprise use. A `.dmg` provides a drag-and-drop installation. Administrators on Team or Enterprise plans choose between these two when preparing to put Claude Desktop on their Macs.